Priya's laptop holds the only copy of a half-finished documentary edit. She also wants to try an agent that renames and sorts footage logs by running shell commands, and the laptop is the nearest machine with Docker.

For the Docker Compose stack of self-hosted Claude Managed Agents, it is the wrong host. Agent tools run in containers on the Docker host, so the machine should hold nothing that needs protecting. A spare or freshly created machine fits better.

The network side deserves a check too. The stack serves plain HTTP on port 8400, published by default only on the loopback address `127.0.0.1`. Under some Docker Engine releases before 28.3.3, other machines on the host's local network can reach that port as well. The stack's prerequisites call for the latest Docker Engine, and the stack is for development only.